Lowering cost and latency on a given agent design can involve prompt caching, cutting input and output tokens that aren't needed, adjusting effort, or choosing a different model. Anthropic provides a Claude API skill that profiles where the app's calls go and suggests savings from options such as these, proposing a single change at a time. That skill, which can help with both cost and latency, is `/claude-api cost-optimize`.